Moving a Ruby SDK application from Claude Opus 5 to Claude Opus 5.5, Claude Opus 5.6 or Claude Sonnet 5.6 changes the default effort level from `high` to `medium`. An application that wants deeper or shallower thinking on those three always-thinking models cannot use a token budget, which returns a 400. The Claude API field that adjusts thinking depth there is `output_config.effort`.

```ruby
output_config: { effort: "high" }
```